**If the Postgres database behind our Claude apps gateway dies, everybody is locked out, right?**

Not necessarily. The gateway process can keep serving inference to developers who are already signed in. It validates their bearer tokens locally with its JWT secret, and session refreshes don't touch the store. New sign-ins are different: they fail until Postgres recovers, because the device flow used at sign-in and its rate-limit counters live in the database.

Whether signed-in developers really keep working comes down to your orchestrator's readiness handling. By default `/readyz` reports not-ready once Postgres is unreachable, so if traffic only reaches ready replicas, inference fails as well, even though the gateway could have served it.